**Relaying Zoom Video SDK Media from Linux to a Live-Streaming Destination**

The Zoom plugin for Claude is a partner-built plugin in the GitHub repository anthropics/knowledge-work-plugins. Its README describes it as a plugin for planning, building, and debugging Zoom integrations, one that routes a user into the right Zoom references without requiring a read of the whole documentation tree first. One of those references is an example titled "Live Streaming (Linux)", which belongs to the plugin's video-sdk skill and is stored at `partner-built/zoom-plugin/skills/video-sdk/linux/examples/live-streaming.md`.

The example describes what it calls a typical pattern for live streaming from the Zoom Video SDK on Linux. The pattern has three stages, listed in this order:

1. **Capture.** The application captures raw audio/video.
2. **Mux/encode.** It then muxes or encodes that media as needed. Muxing, short for multiplexing, means combining separate audio and video streams into one, and encoding means converting media into a format suitable for transmission.
3. **Push.** The result goes out to an RTMP or WebRTC destination. RTMP (Real-Time Messaging Protocol) and WebRTC (Web Real-Time Communication) are technologies for carrying live media.

Two qualifiers in the example limit its claims. The sequence is labeled "typical", and the middle stage is to be done "as needed".

The example also states when the pattern applies: "Use this pattern when you need to relay captured session media to an external live-streaming destination." The media therefore originates in a session, and the place it ends up is external.